Fatima, a mobile developer, keeps a monthly calendar reminder so her company login doesn't lapse in the middle of a release. She wonders whether her coding assistant could tell her instead.

Claude Code 2.1.347 and later does, for sign-ins to an organization managed from the Enterprise Admin Console. In the last 7 days before the sign-in's end date, it warns in two places:

- Interactive terminal sessions show a start-screen warning such as `Your organization sign-in expires in 3 days`.
- `claude -p` with text output prints a line to stderr that begins `Warning: your organization sign-in expires`.

The VS Code chat tab doesn't show the warning, so a week spent only in that tab passes without notice. When Fatima sees the warning, she can renew early by running `claude auth login` in her terminal and selecting the organization.